Marcus keeps a text file on his desktop called "paste-this-first." It holds a paragraph about how he wants pull request feedback organized and another about his commit message format. Before each review or commit in Claude Code, he copies the right paragraph into the prompt, and on busy days he forgets.

Claude Code skills remove this chore. A skill is a markdown file that teaches Claude how to do something a single time. Marcus moves the review paragraph into one skill and the commit format into another. From then on, Claude applies that knowledge automatically whenever it is relevant: the feedback structure when he asks for a PR review, and the format when he asks for a commit message. He writes each instruction once instead of restating it in every request.